The Enterprise AI Transformation Guide for Retail, from Anthropic, is aimed at organizations planning their 2026 priorities and covers three steps that Anthropic calls essential. The first is laying a foundation with stakeholder alignment and governance. The second is launching carefully selected pilots, starting with lower-risk applications. The third is scaling what works while building organizational capability.